**What the Claude for Legal Repository Contains**

Claude for Legal, published on GitHub as anthropics/claude-for-legal, is a collection of reference agents, skills and data connectors for legal work. Its README lists the workflows it addresses: in-house commercial, privacy, product, corporate, employment, litigation, regulatory, AI governance and IP, along with the learning side of the practice, meaning law school clinics and students.

The repository holds four kinds of material.

The first is the set of practice-area plugins, which span in-house, firm and academic legal work. Every plugin is organized around two things: a cold-start interview that learns the user's playbook, and a practice profile stored in a file named `CLAUDE.md`. All of the plugin's skills read from that profile.

The second is a group of managed-agent cookbooks. These serve what the README calls the "scheduled, eyes-on-the-feed workflows," and it names five: renewal watcher, docket watcher, regulatory feed monitor, diligence grid and launch radar.

Third are the MCP connectors, the data connectors that reach outside systems. They fall into two groups. Slack, Google Drive and Box are the general productivity tools. Ironclad, DocuSign, iManage, Everlaw and CourtListener are among the legal-specific systems, and the README indicates that there are more.

The fourth kind is the named agent, an end-to-end workflow agent that carries a job-style name and runs from a single command. Vendor Agreement Reviewer, DSAR Responder, Termination Reviewer and Claim Chart Builder are four examples from a longer list.